`Marketplace name impersonates an official Anthropic/Claude marketplace` is the error Claude Code gives for a plugin marketplace name that poses as an official one. Names such as `official-claude-plugins` or `claude-plugins-v2` trigger it, and so does any name containing a non-ASCII character. The rule also reaches existing registrations: a marketplace already registered under such a name stops loading, and its plugins stop loading with it.